# Annotated Code: Playing a WAV File Through a Zoom Virtual Microphone

A virtual microphone for the Zoom Windows Meeting SDK is a class that implements IZoomSDKVirtualAudioMicEvent, which comes from `<rawdata/rawdata_audio_helper_interface.h>`. It has four callbacks. `onMicInitialize(IZoomSDKAudioRawDataSender* pSender)` supplies the sender object, which the class stores; the other three are onMicStartSend, onMicStopSend and onMicUninitialized. The loop below is condensed from the Zoom plugin's send-raw-data example in anthropics/knowledge-work-plugins, where the stored sender is `audio_sender_`.

```cpp
std::ifstream file(audio_source_, std::ios::binary);
file.seekg(44, std::ios::beg);

const int sampleRate = 48000;  // 48kHz
const size_t chunkSize = 640;  // Send in 640-byte chunks
std::vector<char> buffer(chunkSize);

while (running_ && audio_sender_ && file.good()) {
    file.read(buffer.data(), chunkSize);
    std::streamsize bytesRead = file.gcount();
    if (bytesRead > 0) {
        SDKError err = audio_sender_->send(
            buffer.data(), 
            bytesRead, 
            sampleRate,
            ZoomSDKAudioChannel_Mono  // or ZoomSDKAudioChannel_Stereo
        );
    }
    std::this_thread::sleep_for(std::chrono::microseconds(6667));
}
```

**Opening the file.** The WAV file is opened in binary mode, and `seekg` moves past the first 44 bytes, which is the header length for a standard WAV file.

**Matching parameters.** The example warns that the audio parameters must match your WAV file. It passes 48000 Hz and ZoomSDKAudioChannel_Mono, with ZoomSDKAudioChannel_Stereo available in place of the mono value.

**Chunking.** Each pass reads up to 640 bytes and sends the number of bytes actually read, held in `bytesRead`.

**Pacing.** The sleep of 6667 microseconds derives from the chunk size and the sample rate: 640 bytes divided by 2 bytes per 16-bit sample, divided by 48000 Hz, gives roughly 6.67 ms for each chunk.